**Standard data retention: enabling it for a workspace**

**Standard data retention** is the Claude Console option that turns on 30-day retention for a workspace in an organization with legacy zero data retention. Some organizations, such as those approved for Enterprise Frontier Safeguards, see it as **Anthropic managed**.

1. Open the Data retention page at `platform.claude.com/data-controls/retention` and select the workspace from the top dropdown.
2. Select the option and click **Save**.
3. Accept the terms in the confirmation dialog. Retention starts only after acceptance.
4. Reload and confirm the selection.

Requests from this workspace to Covered Models (those requiring 30-day retention) then succeed.